**What does the Claude advisor model actually see?**

*My executor works out a detailed plan in its thinking. I assumed the advisor reviews all of that. True?*

Don't count on it. In the Claude API advisor tool (beta), the advisor is the higher-intelligence model consulted by the executor, the model performing your task. The transcript given to the advisor includes your system prompt, the tool definitions, earlier turns and tool results, and whatever text the executor has written so far in the current turn. The executor's thinking blocks are not something to rely on the advisor seeing. A plan that exists only in thinking might never reach it, whereas a plan written in the executor's text for the turn is part of the transcript.